**Our team writes Python and uses CloudFormation. I heard the AWS Serverless plugin for Claude is TypeScript-only, so it's no use to us?**

You heard about the defaults, but they aren't a limit. The AWS Serverless plugin in the Claude marketplace defaults to TypeScript as the language and CDK for infrastructure. It also supports Python, JavaScript, CloudFormation and SAM, and the listing's instruction for getting them is "just ask." For your team, that means stating in the prompt that you want Python and CloudFormation. If you leave the language and tooling unspecified, expect TypeScript and CDK, since those are what the plugin uses by default.